**Reviewing a whole Graphite or git-town stack in Claude Code**

When your work is split across a Graphite or git-town stack and you want Claude Code to review all of it, you have to name the range yourself. The release of December 14, 2026 (Claude Code 2.1.347) narrowed the untargeted review to the current branch of such a stack. A plain `/code-review` therefore looks at one branch, while this form takes in everything:

```
/code-review origin/main...HEAD plus uncommitted changes
```